# Questions and answers: building a Claude Code plugin for a Go codebase

**How does Claude get diagnostics and code navigation for our Go files?**
Add an LSP server, the Claude Code plugin component that provides both for a language. It is declared in `.lsp.json` at the plugin root, and this declaration attaches the Go language server to `.go` files:

```json
{
  "gopls": {
    "command": "gopls",
    "args": ["serve"],
    "extensionToLanguage": {
      ".go": "go"
    }
  }
}
```

**Where do our review instructions go?**
Put them in a skill: a `SKILL.md` file stored in a directory of its own under `skills/`, such as `skills/review/SKILL.md`. Give its frontmatter a `description`, which is how Claude knows when to load it. Users can also run the skill as a command.

**Can the security check run in its own context window?**
Yes, as a subagent. A subagent is a separate assistant with its own instructions and context window, and Claude can delegate a task to it. One Markdown file under `agents/` defines one subagent, and the text below the frontmatter is its system prompt:

```markdown
---
name: security-reviewer
description: Reviews code changes for security issues. Use after edits to authentication or input handling.
model: sonnet
---

You are a security reviewer. Read the changed files and report injection, authentication, and secrets-handling risks.
```

**Some files must never be edited. Should that be a line in the skill?**
No. A rule that has to hold every time, such as blocking edits to protected files, belongs in the plugin as a hook. A hook runs automatically at a point in Claude Code's lifecycle, whereas a skill is loaded when its description matches the task or when a user runs it.